**Isn't the script Claude runs in the browser sandboxed away from the site's cookies? I want it on for a logged-in session.**

It isn't isolated, and a session holding credentials is the wrong place for it. Code executed through the `javascript_exec` member of the browser use tool (`browser_toolset_20260801`) has the page's full privileges: it can use the page's cookies and storage and make same-origin requests. The member is disabled by default.

Where you do enable it, four precautions apply:

- Use it only in sessions that hold no credentials.
- Keep your domain allowlist in force.
- Handle the returned value as untrusted input.
- Log the code that Claude emits.

For the logged-in session you describe, leave `javascript_exec` off.